**Three tool calls finish at different times. Could I send each result as its own message, with progress updates between?**

*I'm streaming status to a UI and mirroring it into the Claude API history.*

Keep the progress updates out of that spot. The user message holding the `tool_result` blocks must directly follow the assistant message holding the matching `tool_use` blocks, and no message may sit between them. Put one result per call into that user message.

Async tools loosen the rule only partly: a call's first `tool_result` still has to come immediately after the assistant message, while later blocks for that call go in later messages.

If the API responds with "tool_use ids were found without tool_result blocks immediately after", check the formatting of your tool results.